**Q: My riv2025-long-horizon-coding-agent-demo run seems hung. I believe the ID I need to stop it is in the comment on the GitHub issue. Is that so, and how do I check what it's doing first?**

Yes, the session ID comes from the issue comment. In Anthropic's archived riv2025-long-horizon-coding-agent-demo, you monitor a live run in two ways. One is running `aws logs filter-log-events` on the CloudWatch log group `/aws/bedrock-agentcore/runtimes/<YOUR_RUNTIME_ID>-DEFAULT`. The other is listing recent commits on `agent-runtime`, the branch that the agent commits to, with `gh api`. A stuck session is stopped with `make stop-session`.

```bash
# Check agent-runtime commits
gh api "repos/YOUR_ORG/YOUR_REPO/commits?sha=agent-runtime&per_page=5" \
  --jq '.[] | .sha[:8] + " " + .commit.author.date + " " + (.commit.message | split("\n")[0])'

# Stop a stuck session
make stop-session SESSION_ID=<id-from-issue-comment>
```